`ANTHROPIC_AUTH_TOKEN` is the environment variable from which the Anthropic SDK and the `ant` CLI take the `org:admin` access token for Workload Identity Federation (WIF) calls to the Admin API. In an automated workload, the SDK and CLI instead perform the federation exchange themselves, trading the workload's identity token for an access token. Either way, a Python client needs no constructor arguments. A workload that uses curl mints its own token and holds it in `ANTHROPIC_AUTH_TOKEN`.

```python
client = anthropic.Anthropic()

service_accounts = client.organization.service_accounts.list()
```